By default, users of Claude Desktop on 3P (third-party deployments) cannot apply a usage tag to a chat or session outside a project. Changing that tag's `chatsAndSessions` from `off` to `optional` or `required` allows it. To block project creation until the tag is filled in, set the boolean `required`. To replace free text with a fixed choice, provide a string list in `values`.

```json
{"name": "client", "required": true, "chatsAndSessions": "required"}
```

The entry above sets no list, so any text is accepted. Such entries belong to `usageTags`, a beta key available from version 18.57950.0.